Asking "is this offer competitive", "model this equity grant" or "what should we pay a [role]" matches the triggers listed for one skill in Anthropic's HR plugin, and so does uploading compensation data in order to find outliers and retention risks. That skill is comp-analysis, from the anthropics/knowledge-work-plugins repository. A user can also call it explicitly as `/comp-analysis $ARGUMENTS`, where the argument is a role, a level or a dataset, as its front matter indicates:

```
argument-hint: "<role, level, or dataset>"
```